**Q: Before I approve anything, what will Claude actually show me when I use payroll-prep?**

You get a run sheet, which is the proposed payroll laid out for review. The payroll-prep skill in Anthropic's small-business plugin has Claude present it person by person, showing each employee's hours by type and gross pay. Any anomaly flag is attached to the person it belongs to, so a missing clock-out appears beside that worker's line. After the individual rows come the totals: total hours, total gross, employer taxes and contributions if those figures are available, the total cash needed, and the pay date.